The session memory summary in the Claude Cookbook's "Session memory compaction" example is the condensed record of a conversation after compaction. In that Python example, which uses `claude-sonnet-4-6` on a short story project, the summary has six headings in this order: User Intent, Completed Work, Errors & Corrections, Active Work, Pending Tasks and Key References. Errors & Corrections lists items such as the first three plot ideas, which the user explicitly rejected as not unique or unexpected enough.